**Where notebook cells and PDF data appear after a read (Python Agent SDK)**

Notebook cells that Claude has read arrive as a list under `file.cells`, in a `Read` tool result whose `type` is `"notebook"`. Encoded PDF data arrives under `file.base64`, next to the byte count `originalSize`, in a result whose `type` is `"pdf"`. In the Python Agent SDK, both shapes name the file that was read with `filePath`.

```python
# output is the Read tool's output dict
if output["type"] == "notebook":
    cells = output["file"]["cells"]
elif output["type"] == "pdf":
    data = output["file"]["base64"]
```